**How do I stop Claude from calling tools on one request while the `tools` list stays in place?**

Send `tool_choice` with the type `none`. In the Claude Messages API, that option means Claude can't call tools:

```json
{ "type": "none" }
```

You have to set it explicitly here, because the default depends on what the request contains. When tools are provided, an omitted `tool_choice` becomes `auto`, and Claude determines whether to call one. Only a request with no tools at all defaults to `none`. If you use prompt caching, note that moving from `auto` on one request to `none` on the next invalidates the cached messages, while tool definitions and the system prompt stay cached.